**How to Download a Chat File and Check Its Hash with the Claude Compliance API**

These steps fetch a file referenced in chat messages and compare the two MD5 values that the Claude Compliance API provides for it. An MD5 is a hash, a short value computed from a file's bytes.

1. Request the metadata with GET `/v1/compliance/apps/chats/files/{claude_file_id}`. This call describes the file and does not download its content.

2. Read `mime_type` and `size_bytes`. Both describe the file's preferred downloadable variant. A typical `mime_type` is 'application/pdf', but the field may be null for files with no downloadable content, such as code-interpreter outputs. `size_bytes` is a number of bytes when the size is known and null otherwise.

3. Note the `md5` field. It is the lowercase hex MD5 of the preferred downloadable variant as recorded at upload time. It is null when no stored hash is available, so the comparison in step 6 is not always possible.

4. Download the binary content with GET `/v1/compliance/apps/chats/files/{claude_file_id}/content`.

5. Read the `Content-MD5` header on that response. It is computed over the exact bytes served and is encoded in base64 per RFC 1864.

6. Put the two values in the same encoding before comparing them, since `md5` is hex and `Content-MD5` is base64.

7. If the values disagree, go by the header. `Content-MD5` is authoritative over the `md5` field in the metadata.